A retail chain's inventory chatbot and its supplier-email tool live in different Google Cloud projects, and both use Claude Models on Google Cloud (Anthropic managed). After Anthropic flags a message, a developer starts searching each project's logs in turn to learn where it came from.

The message record narrows the search. The Safety Cases API (beta, part of the Compliance API) returns the recorded sender in the `actor` field whenever a flagged message is read. On this platform, the sender is a `federated_actor` that names the Google Cloud caller.

`subject` holds the caller's identifier, and `provider.project_number` holds the project's number. Comparing that number with the chain's projects shows whether the chatbot or the email tool sent the request. If Anthropic recorded no sender, `actor` is `null`. The person who wrote the prompt is found through the chain's own logs of message IDs.